**A colleague's shell script sends five headers on every Claude API call and mine sends three. Which of us is doing it right?**

Either script can be correct, depending on the key and the features involved. A raw HTTP request to the Claude API normally carries three headers: `Content-Type: application/json`, `x-api-key` with the API key, and `anthropic-version: 2026-10-21`.

```bash
curl https://api.anthropic.com/v1/messages \
  -H "Content-Type: application/json" \
  -H "x-api-key: $ANTHROPIC_API_KEY" \
  -H "anthropic-version: 2026-10-21" \
  -d '{"model":"claude-opus-5-6","max_tokens":16000,"messages":[{"role":"user","content":"Name three rivers."}]}'
```

The other two are conditional. `anthropic-beta` becomes required when the request uses a beta feature. `anthropic-workspace-id` becomes required when the key is scoped to the whole organization, although Admin API requests refuse that header. If your calls use no beta feature and your key isn't organization-wide, three headers are enough.